**How long an uploaded file lasts**

A file stored in the Claude API's Files API remains available until the app deletes it. Once it is gone, there is no way to get it back, so it is worth confirming that no request still uses its file ID (the short identifier returned at upload). In the Anthropic Python SDK, where `client` is `anthropic.Anthropic()`, the call that ends a file's life takes that ID:

```python
client.files.delete(file_id)
```